**The image token formula for Claude**

The image token formula in the Claude Academy course "Claude with Amazon Bedrock" gives the number of tokens that each image sent to Claude counts as:

tokens = ⌈width / 28⌉ × ⌈height / 28⌉

The ⌈ ⌉ brackets mean rounding up to the next whole number, and the rounding is applied to each dimension before multiplying. For an 800 by 600 pixel image, 800 / 28 rounds up to 29 and 600 / 28 rounds up to 22, so the image counts as 29 × 22 = 638 tokens.